**I've shipped plenty of services, but what rollout steps did the Claude Cookbook RAG guide's eval expect an answer to cover?**

One reference answer, meaning the expected response used for grading, in the Retrieval Augmented Generation guide's evaluation (July 2, 2024) listed seven recommendations:

1. Retry logic for error handling
2. Thorough staging and testing
3. Load testing
4. Error handling and logging setup
5. A gradual rollout process
6. Documentation and training
7. Monitoring and alerting

In the recorded run, the answer generated by Claude 3 Haiku covered all seven and added more specific implementation details. The Claude 3.5 Sonnet judge found no contradictions and no missing critical information, so it marked the answer correct.